Testing alone at his desk, Yusuf toggles his own webcam on and off in the remote guitar-lesson app he is writing, and the handler he wrote for cameras starting never runs. He suspects a bug.

His handler listens for `peer-video-state-change`, and in the Zoom Video SDK for Web that event fires when a remote participant's video starts or stops. The event-handling guide of the partner-built Zoom plugin, in Anthropic's knowledge-work-plugins repository, makes this a key point: the event is for remote video, not your own video. Changes in local capture come through a different event, `video-capturing-change`. To exercise his handler, Yusuf needs a second participant to toggle a camera. The payload then holds an `action` and a `userId`:

```javascript
client.on('peer-video-state-change', async (payload) => {
  const { action, userId } = payload;
  if (action === 'Start') {
    const element = await stream.attachVideo(userId, VideoQuality.Video_360P);
    document.getElementById(`video-${userId}`)?.appendChild(element);
  } else if (action === 'Stop') {
    await stream.detachVideo(userId);
  }
});
```